**Why does everyone say "list your workspaces" when the Claude Tag API returns a bare 404? My failing call has nothing to do with listing.**

An unfiltered list request names no resource, so a bad ID can't make it fail. Send it to the Claude Tag API (beta) with the failing call's key and headers, then read the status:

- **`200`:** An ID in your original path, body or query is wrong. It wasn't found, isn't your organization's, or belongs to an Enterprise Grid workspace that isn't set up yet.
- **`404`:** The `anthropic-beta: experimental-claude-tag-2026-10-21` header is missing, or the API isn't enabled. It is for Claude Enterprise organizations only.
- **Anything else:** Fix that error before returning to the `404`.

For channel setup requests, check the channel's conditions in Slack first.